**Q: My problem is symmetric in x, y and z. Going by the math-olympiad plugin's advice, I can always just assume x≤y≤z, can't I?**

A: Not always. The solver heuristics file in Anthropic's math-olympiad plugin does list this move, under the name "Symmetry → WLOG", where WLOG stands for "without loss of generality". It says that a problem symmetric in x, y, z lets you assume x≤y≤z, and then adds a condition: "But only if the conclusion is ALSO symmetric." Symmetric hypotheses are therefore not sufficient. Before fixing the order of the variables, check that the statement you are trying to prove also treats x, y and z symmetrically.